Tracking Field is a Zoom Meetings API tag with five operations on two paths. The collection path `/tracking_fields` accepts GET to list tracking fields and POST to create one. The item path `/tracking_fields/{fieldId}` accepts GET, PATCH and DELETE to get, update and delete a single tracking field. The Zoom plugin for Claude in anthropics/knowledge-work-plugins lists the operation IDs in its Meetings reference.

```text
GET    /tracking_fields            trackingfieldList
POST   /tracking_fields            trackingfieldCreate
GET    /tracking_fields/{fieldId}  trackingfieldGet
PATCH  /tracking_fields/{fieldId}  trackingfieldUpdate
DELETE /tracking_fields/{fieldId}  trackingfieldDelete
```